Mid-conversation tool changes (beta) and mid-conversation system messages (stable) are sibling features of the Claude Messages API, available on the same models, such as `claude-opus-5-6` and `claude-sonnet-5-6`. The first alters which tools Claude is offered, and the second alters its system instructions. Both work partway through a conversation and leave intact the cached prefix, meaning the earlier part of the prompt that prompt caching reuses. Each is delivered by appending a message with `role: "system"` to `messages`, while the top-level `system` and `tools` fields stay as first sent. Tool changes also require a beta header.